Write to a temporary file created under `umask 077`, move that file to its final name, and keep the value out of all logs: these are the file-handling rules for a root script that copies secrets from another secret manager to the self-hosted Agent Proxy for Claude Code. The finished file must be mode 600 with the proxy's account as owner, inside a directory of mode 755 owned by `root:root`. The temporary file is made in that directory too. The final location of each secret is `/run/agent-proxy-secrets/<id>`.